When a request is blocked by a deny verdict in Inference hooks (Claude Enterprise organizations only), the message shown to the end user comes from the organization's AI security server, the service that issued the verdict. Truncation applies at 500 characters, so longer text is cut off. The field holding this user-facing message is `deny_reason`.